**What does an identity provider entry look like in the self-hosted Claude Managed Agents settings file?**

*I'm new to this and learn best from examples. Could someone show me the YAML for hooking up something like Okta?*

An issuer entry, which describes one OpenID Connect identity provider, goes under `auth.issuers` in the settings file of your self-hosted Claude Managed Agents server:

```yaml
auth:
  issuers:
    - name: okta
      issuer_url: https://login.example.com/oauth2/default
      audiences: [api://cma-server]
      roles:
        - group: cma-admins
          role: admin
        - group: "eng-*"
          role: developer
```

Here the exact group `cma-admins` maps to `admin`, and the wildcard pattern `"eng-*"` maps to `developer`. Restart your servers after adding the entry. Don't reuse these `roles` entries with a provider that signs every customer's tokens under one issuer URL, such as Google or GitHub Actions, because they aren't safe there.